**Q: I lead development at an advisory firm. Did anyone in the Claude for Financial Advisors announcement talk about what changes for in-house engineering teams?**

One quote in Anthropic's announcement did. It opened with "MCPs are fundamentally changing how we build technology for advisors," and tied that to having Claude and Zocks, an AI meeting assistant for financial advisors, integrated directly into the quoted firm's stack. With that integration, the speaker said, problems that once required months of configuration and dependence on outside partners could increasingly be solved by the firm's own development team. The speaker described gaining the freedom to move faster, work with best-in-class partners and build around the way advisors actually operate, making the technology adapt to advisors instead of asking them to adapt to it.